An administrator of a Claude Enterprise organization who wants to see which spend limit applies to each member, next to that member's period-to-date spend, can get both from one Claude API call. The call is List Effective Spend Limits, a beta organization endpoint reached with a GET request to `/v1/organizations/spend_limits/effective`. A Claude Console organization cannot get this report, because support covers Claude Enterprise organizations only.